**Worked example: reaching a local dev server by name under Anthropic Sandbox Runtime (srt)**

A developer maps `myapp.test` to a local server through `/etc/hosts`, with the server on `127.0.0.1:3000`, and runs a command under `srt`. Allow-listing only the hostname is not enough. The srt proxy applies a resolved-address check to allowed hostnames: it resolves the name, drops denied addresses, and refuses the connection if none survive. Loopback is denied.

Pointing the name at the machine's LAN address does not help either. The check denies every address currently assigned to the host's own network interfaces, since a service bound to `0.0.0.0` answers there just as it does on loopback.

The supported fix is to allow-list the IP literal beside the name:

```json
{
  "network": {
    "allowedDomains": ["myapp.test", "127.0.0.1:3000"],
    "deniedDomains": []
  }
}
```

Allowlist entries that are IP literals are left alone as an explicit choice. A hostname may then resolve to an otherwise-denied address when that literal, on that port, is in `allowedDomains`, because reaching it by name grants nothing the literal does not. No separate carve-out list exists. An IP literal in `deniedDomains` still wins: such literals join the denied set, with their `:port` honoured, as do entries in `deniedResolvedAddresses`. The name `localhost` and names under `.localhost` resolve to loopback or an allow-listed literal and nothing else.

Two configurations change the picture. When a connection goes through `mitmProxy` or `parentProxy`, including a parent proxy taken from `HTTP_PROXY` / `HTTPS_PROXY` in srt's own environment, the check is not evaluated; that hop does the resolving and owns its address policy. And on macOS, `allowLocalBinding` lets the sandboxed process connect to loopback ports without going through the proxy at all, which puts those connections outside the check.